The ported program builds and starts without crashing, and a QA manager at a ticketing firm asks the question that decides whether it ships: does it act the way the old program did? In Anthropic's six-step process for AI code migrations with Claude Code, published July 16, 2026, that question belongs to step 6, the final step, which compares program behavior across the two codebases. The files have already been translated, compiled and smoke tested. They are now sharded, meaning split into portions, and the test suite from the prerequisite stage is run against them. "Fixer agents" take the failed tests and review each against both the old and the new codebase. Adversarial reviewers then check the fixes that those agents make.